**Filesystem limits in Chat (Claude Desktop on 3P)**

Chat in Claude Desktop on third-party (3P) confines Claude's filesystem access to a short list: the conversation's own uploads and scratch directories, its own transcript and saved tool results (read-only), the memory that the conversation uses, and live artifacts, designs, and slide decks. Claude can change those last three only with its artifact tools. Two further read permissions exist: folders added to a project, and, in Claude Desktop 19.56994.0 or later, the user's earlier chats and tasks. Claude can't read or write anything else on the filesystem.